**Holding interim output until a 20-minute job ends is too slow for us. Is there a faster route?**

*We use async tools on the Claude Messages API. Claude's response to our first `status: "running"` result was empty, so we left it out of `messages`, and that result is still in the last `user` message.*

Yes, in two steps. Send the request again, with the first running result as it is. Then, after Claude's response, send the interim output as a late result, meaning another `tool_result` block for the same call. The extra request is needed because the message that holds the first running result can contain only one result for the call, and output doesn't belong in a first running result. If the delay turns out to be acceptable, put the output in the final result.